# Decision guide: disable, redirect or narrow a Claude API organization webhook endpoint

Organization webhook endpoints are a beta feature of the Claude API. Each one sends event deliveries to an HTTPS URL and belongs to the organization, not to one of its workspaces. The choices below all use `POST /v1/organizations/webhooks/{webhook_endpoint_id}` with the required header `anthropic-beta: webhooks-2026-10-07`.

**You want deliveries to stop, and missing those events is acceptable.** Send `{"state": "disabled"}`. Deliveries stop, and any event that happens while the endpoint is disabled is never delivered. Disabling does not hold events for later.

**The endpoint is disabled and should work again.** Send `{"state": "enabled"}`. Deliveries resume and the endpoint's `disabled_reason` field is cleared. Nothing from the disabled period arrives afterward.

**Your receiver has a new address.** Send a new `url`, the HTTPS URL that deliveries go to. There is no need to touch `state`, because only the fields in the body are changed.

**You want fewer kinds of events.** Send `enabled_events` with exactly the types to keep. The list replaces the entire set. An endpoint that should hear only about key failures would get:

```json
{"enabled_events": ["external_key.failed"]}
```

Seven event types are accepted in total, and `external_key.failed`, `external_key.recovered` and `external_storage.failed` are three of them.

**You want no events at all.** An empty `enabled_events` list will not achieve this, because the API treats it as leaving the set unchanged. Use `"state": "disabled"`.

None of these options is available to organizations with HIPAA readiness enabled, and requests return `404` until Anthropic has turned the feature on for your organization.